**One deadline for everyone in a domain claim**

Two colleagues whose personal Claude accounts fall under the same Claude Enterprise domain claim face the same cutoff date, even if one signs in on the first day and the other three weeks later. The clock starts when the admin initiates the claim and runs for 30 days, with no per-user countdown. An admin who would prefer a shorter or longer period has no option to choose one, because the migration window in domain claiming is always 30 days.